**Pointing a Bedrock agent at a skills folder in S3**

Only a general purpose bucket can hold the S3 skills folder of a Managed Agents agent on Amazon Bedrock, and it is referred to by bucket name, since an access point alias is not to be used. At least one folder name follows the bucket, in the form `s3://bucket/folder/`. The length limit of 1024 characters applies after any `{session_id}` template variable is filled in. The Anthropic Terraform provider takes this location in `skills.s3_mount.s3_uri` of `anthropic_beta_bedrock_agent`.

```terraform
skills = [{ s3_mount = { s3_uri = "s3://bucket/folder/", region = "us-east-1" } }]
```